The build of a dog-grooming salon's appointment helper broke the moment its developer replaced a text-only message with a photo plus a question. She used square brackets, exactly as she had one line above for the list of messages, and the compiler answered with CS9174.

The two properties accept different syntax in the Claude API C# SDK. `Messages` on `MessageCreateParams` takes a `[...]` collection expression. A message's `Content` doesn't: a bare `[...]` assigned there is what raises CS9174. Content blocks must go in an explicit `new List<ContentBlockParam> { ... }`, which needs `using System.Collections.Generic;`.

```csharp
var response = await client.Messages.Create(new MessageCreateParams
{
    Model = "claude-opus-5-6",
    MaxTokens = 1024,
    Messages =                                        // brackets compile here
    [
        new UserMessageParam
        {
            Content = new List<ContentBlockParam>     // bare brackets here: CS9174
            {
                new ImageBlockParam { Source = new UrlImageSource { Url = "https://example.com/poodle.jpg" } },
                new TextBlockParam { Text = "Describe this dog's coat." },
            },
        },
    ],
});
```